**Q: Which Sonnet model does Claude Code use by default on the Anthropic API? I thought it was still an older one.**

That changed with Claude Code 2.1.284, released September 28, 2026. The release added Claude Sonnet 5.5, whose model ID is `claude-sonnet-5-5`, and made it the default Sonnet model on the Anthropic API. Claude Sonnet 5.5 arrived with a 1M context window, priced at $2/$10 per million tokens (Mtok), with cache reads at $0.20/Mtok. That cache-read figure is the one given for Claude Sonnet 5.5, so don't carry it over to other models. The default was announced for the Anthropic API specifically. To see whether your installation is 2.1.284 or later, run:

```
claude --version
```